Working out who needs a new agent identity key set for self-hosted Claude Managed Agents can go beyond MCP servers and gateways. Authorization servers may be on the list too, along with the client registration behind each `client_id` setting, whether the key is changing by plan or because it leaked. Their administrators should get every key set you publish. This applies to deployments that use workload authorization grants.